**We've been reviewing the KYC Screener managed agent in `anthropics/financial-services`, and my read is that the orchestrator can query the screening service but can't change anything through it. Have I got that right?**

Yes. The KYC Screener template groups `rules-engine` and the Orchestrator into a single tier, and that tier's one connector is screening, set to read-only. It is also the only one of the three tiers with a connector. Its tools are `Read`, `Grep`, `Glob` and `Agent`; `Write` and `Edit` are not among them. The tier does not touch the untrusted onboarding documents either, since in this template that contact is limited to the `doc-reader` tier.